While tidying up last spring, an engineer at a wind farm operator added a named volume to the Compose file behind the turbine-maintenance assistant. The file has nothing else unusual, and he assumes one small entry won't stop him from updating without an interruption.

It does. The no-gap change for a Claude Enterprise MCP tunnel on Docker Compose runs a second project from the same directory before the first one stops, and it requires a `docker-compose.yaml` that is free of five things: `name`, `networks`, `ports`, `container_name` and named volumes. A single one of them disqualifies the install, even when the procedure's other three conditions hold.

With the volume in the file, he deploys the change with a gap: stop `tunnel-client`, then recreate `mcp-proxy` and `tunnel-client` together. The host accepts no new requests until open calls end and the new tunnel client connects.